# Reusing a Cloud KMS key as a Claude customer-managed encryption key

A customer-managed encryption key (CMEK) is a key that lives in your own cloud account and protects data in Claude. You don't have to create a fresh Google Cloud KMS key for it. A key you already own works once it has two things, set up in this order: the organization label, and then access for Anthropic's service account.

## 1. Label the key

Anthropic's verification looks for a label named `anthropic-org-<ORGANIZATION_UUID>` whose value is `true`, and it fails without one. `<ORGANIZATION_UUID>` is your Anthropic organization ID, which is the UUID with no `org_` prefix, written in lowercase.

```bash
gcloud kms keys update <your-key-name> \
  --project=<your-project-id> \
  --location=<region> \
  --keyring=<your-keyring-name> \
  --update-labels=anthropic-org-<ORGANIZATION_UUID>=true
```

Labels already on the key stay in place. The four remaining placeholders can be read from the key's full resource name:

```text
projects/<your-project-id>/locations/<region>/keyRings/<your-keyring-name>/cryptoKeys/<your-key-name>
```

## 2. Grant access

Give Anthropic's service account the roles `roles/cloudkms.cryptoKeyEncrypterDecrypter` and `roles/cloudkms.viewer` on the key. The account is:

```text
anthropic-cmek-client-us@gcp-anthropic-cmek-clients.iam.gserviceaccount.com
```

Never substitute an address that arrived by email or chat.

## 3. Move to Claude

The remaining work happens on the Claude side. On Claude Platform, you add the key and attach it to a workspace, either by hand in the Claude Console or with a script that uses the Admin API. Claude Models on Google Cloud (Anthropic managed) uses the Claude Platform steps too.